An hour before a client demo, consultant Beatriz finds that a failed Claude Code update on Windows has left `%USERPROFILE%\.local\bin` without `claude.exe`. The folder does hold backups whose names begin with `claude.exe.old.` and end in numeric timestamps, and she is unsure which to pick.

One PowerShell command sorts them by name, takes the newest, and renames it to `claude.exe`:

```powershell
Get-ChildItem "$env:USERPROFILE\.local\bin\claude.exe.old.*" | Sort-Object Name | Select-Object -Last 1 | Rename-Item -NewName claude.exe
```

Next she runs `claude --version`, and a version number tells her the restore worked. In two cases a reinstall is the answer: when no `claude.exe.old.*` file exists, or when `claude` keeps failing after the rename. The reinstall command in PowerShell is:

```powershell
irm https://claude.ai/install.ps1 | iex
```